Engineers on Aisha's mobile team keep API keys in their shell environment. She is about to approve a Claude Code plugin and wants to know whether its code could see those values or alter the environment other programs start with.

Because the plugin is a mod, which runs code inside Claude Code with the user's permissions, she runs `claude plugin validate` on its directory and reads the `calls:` lines. `$.env.get` and `$.settings.read` mean the mod reads environment variables and settings, which can hold API keys. An `env reads:` line in the output names each variable.

`$.env.set` works in the other direction. It sets an environment variable for Claude Code and for the commands and MCP servers that Claude Code starts afterward, which can change what those programs run. Each variable the mod sets is named on an `env writes:` line.